**Q: What does a Claude Code subagent definition actually look like? Is it JSON?**

Anthropic's example definitions are Markdown with YAML frontmatter between `---` lines. This one is shortened from the code reviewer example:

```markdown
---
name: code-reviewer
description: Expert code review specialist. Proactively reviews code for quality, security, and maintainability. Use immediately after writing or modifying code.
tools: Read, Grep, Glob, Bash
model: inherit
---

You are a senior code reviewer ensuring high standards of code quality and security.
```

The frontmatter holds `name`, `description`, and a comma-separated `tools` list. Some examples add `model`, and others omit it. Below the closing `---` comes the body of instructions. The example descriptions also tell Claude when to delegate, with cues such as "Use immediately after writing or modifying code" or "Use proactively when encountering any issues."